Claude organization data exports, available to Team and Enterprise Primary Owners, omit the Word, Excel, PowerPoint, and PDF files that Claude creates. Users can save those files by downloading them from the chat, and this works only while the files are still available there. For Enterprise organizations that use the Compliance API, there is a second possible route, since that API may also be able to retrieve the files.